# How to release, inspect and roll back an organization-owned Plugin

These steps use the beta Organization endpoints of the Claude API. A Plugin holds stored versions, and the "served version" is the one that the organization's members get.

**1. Create the Plugin.** Upload the files of the first version to `POST /v1/organizations/plugins`. This one call creates both the organization-owned Plugin and its first version. Afterwards, `GET /v1/organizations/plugins/{plugin_id}` retrieves the Plugin by ID.

**2. Release an update.** Upload the new version's files to `POST /v1/organizations/plugins/{plugin_id}/versions`. The upload becomes the version served to members, unless the served version has been pinned (see step 5).

**3. Review the history.** Call `GET /v1/organizations/plugins/{plugin_id}/versions` for the versions, which arrive newest first. To look at a single one, use `GET /v1/organizations/plugins/{plugin_id}/versions/{version}`, which retrieves a version by its ID or retrieves the Plugin's newest version.

**4. Check the files.** `GET /v1/organizations/plugins/{plugin_id}/versions/{version}/content` downloads that version's `.zip` archive exactly as stored. The same endpoint has a side effect worth knowing for other Plugins: downloads of Plugins from members' personal plugin marketplaces can be recorded on the Compliance API activity feed.

**5. Roll back only after weighing the cost.** Update Plugin, `POST /v1/organizations/plugins/{plugin_id}`, changes which stored version members are served, for example an earlier one. Calling it pins the served version. From then on, uploads through this API are still stored but no longer change what is served. Pinning cannot currently be undone, either through the API or in claude.ai, so the automatic release described in step 2 stops for that Plugin.